A finance analyst at a cosmetics retailer has to prepare a quarterly review. The questions he has been sent cover three areas: what customers ordered, what they sent back, and what they put in their carts. The company sells through Commerce Layer, and he wants one way into all three histories.

The Commerce Layer Metrics plugin in the Claude marketplace covers those areas. Its Metrics Local MCP Server exposes a set of tools that interact with the Commerce Layer Metrics API, which is documented at https://docs.commercelayer.io/metrics. According to the plugin's listing, the server "enables you to extract almost any kind of data information from your organization order, return, or cart history."

The claim is the listing's own, and it says "almost any kind", which stops short of everything. The analyst can install the server through the listing's "Add to Claude" link and compare its tool list with his questions.